"If I click this, do I only forget the login on this laptop, or do I cancel it on the provider's side too?" Marcus, a support engineer at a payroll software firm, hesitates with his cursor over the button and considers asking a colleague before touching it.

The MCP Inspector web client answers the question before anything is removed. Its three controls for clearing OAuth state are **Clear OAuth state and disconnect** in the Connection Info panel, the **Clear OAuth** button on a server's card, and the **Clear OAuth** icon in the header beside **Disconnect**. Each asks for confirmation, and the confirmation says whether the grant will be revoked too. Revoking means cancelling the grant at the authorization server, in addition to clearing what the Inspector stored. Marcus can click, read the prompt, and then decide whether to go ahead.